**Q: I came across something called PopHIVE in the Claude marketplace. What is it, and who is behind the data?**

PopHIVE is a plugin for Claude that provides harmonized US public health surveillance data from the Yale School of Public Health. Its marketplace page, at claude.com/marketplace/plugins/pophive, describes it in one line as "Yale's harmonized US public health surveillance data" and offers an "Add to Claude" link. The subject matter is population health across US states and counties, including respiratory disease activity, chronic disease prevalence, injury trends and childhood vaccination coverage.